`base_url` is an argument of `AnthropicGoogleCloud`, the Anthropic Python SDK client for Claude Models on Google Cloud (Anthropic managed). Setting it overrides the gateway URL that the client would otherwise derive, and the override applies to every route. The matching environment variable is `ANTHROPIC_GOOGLE_CLOUD_BASE_URL`. The similarly named `ANTHROPIC_BASE_URL` is never read by this client.